Roughly 555k words, or 2.5M Unicode characters, is how much text 1M tokens represents on the current Claude tokenizer, the one that debuted with Claude Opus 4.7. A 400k-word manuscript sits under that estimate, for instance. The estimate is useful when sizing input for Claude Opus 4.8, a model whose context window is 1M tokens and which reads text and images while answering in text.